**I prototyped a Claude Managed Agents agent in Python with spreadsheet skills and our in-house skill. How much changes when I port it to TypeScript?**

Very little. In Python, the beta call takes keyword arguments, attaching Anthropic's `xlsx` skill by name and your custom skill by its Skills API ID:

```python
agent = client.beta.agents.create(
    name="Financial Agent",
    model="claude-opus-5-6",
    system="You are a financial analysis agent.",
    skills=[
        {"type": "anthropic", "skill_id": "xlsx"},
        {"type": "custom", "skill_id": "skill_abc123", "version": "latest"},
    ]
)
```

The TypeScript SDK takes the same fields in one object, and you await the call:

```ts
const agent = await client.beta.agents.create({
  name: "Financial Agent",
  model: "claude-opus-5-6",
  system: "You are a financial analysis agent.",
  skills: [
    { type: "anthropic", skill_id: "xlsx" },
    { type: "custom", skill_id: "skill_abc123", version: "latest" },
  ],
});
```

Substitute your own skill's ID for `skill_abc123`. The `xlsx` entry omits `version`, which defaults to `"latest"`.